**An unrecognized source type stops validation**

A misspelled or made-up type in a plugin's fetch location is an error in a Claude Code marketplace file. The validator compares each entry's `source` against the supported plugin source types, and a type outside that set has nothing to match. Maintainers checking `marketplace.json` with `claude plugin validate` then see `Invalid input` on the entry's `source`. Replacing the value with a supported type, `github` or `npm` for example, along with that type's required fields, addresses this cause.